A file uploaded to the Claude Files API can be given a lifetime of anywhere between 1 hour and 90 days. The clock starts at the upload, and the duration is written in whole seconds, which makes the range 3,600 to 7,776,000.

```php
use Anthropic\Core\FileParam;

$temporary = $client->files->upload(
    file: FileParam::fromString($content, 'report.txt', contentType: 'text/plain'),
    expiresInSeconds: 3600,
);
```

This example picks the one-hour minimum. In the Anthropic PHP SDK (0.43.0 or later, no beta header), the upload parameter that holds the lifetime is `expiresInSeconds`.